Consider a workload that sends 3 million input tokens to Claude Sonnet 5 and receives 1 million output tokens. At the base rates of $2 per million in and $10 per million out, the input comes to $6 and the output to $10, for $16 in total. The same volume can cost $8 when it receives the 50% discount on input and output that comes with the Batch API.